An IT lead has worked through every known fix for a misbehaving laptop and still can't explain the failure. She has been gathering screenshots and copied error text into an email, and she wants something more organized to pass along for outside help.

Claude Desktop has a diagnostic report for this purpose. It produces a bundle that an administrator of Claude for Government can send to the agency's Anthropic representative for troubleshooting. The report is also useful during the agency's own investigation: when the app detects a managed configuration profile but can't read its values, the diagnostic report lists what the app could not parse.

One step comes before sending, which is to review the bundle. The IT lead generates the diagnostic report for the affected laptop, looks through the resulting bundle, and only then sends it to her Anthropic representative.